Claude for PowerPoint works from a description. The user says what they need, and Claude generates slides in response, matching them to the user's brand guidelines. The description is the user's side of the exchange, and the on-brand slides are Claude's side. This happens within the PowerPoint app, and the product is also known as Claude in PowerPoint.